**I thought thinking blocks were disposable as far as the cache goes. Has that changed for agents that reason mid-loop?**

They aren't disposable, and interleaved thinking raises the price of touching them. Interleaved thinking is the Claude Platform feature in which Claude reasons between tool calls instead of only at the start of its turn. A Claude Opus 5.6 loop in the Messages API therefore has more thinking blocks sitting between its tool results. When you drop or clear one of them, a larger share of the cache is invalidated. The normal pattern in a tool loop is to send each response back whole, thinking blocks included, when you return the next tool result. Weigh the cache loss before you remove a block.